No account takeover, no bulk-buy and no arbitrage are three practices ruled out in one Claude marketplace listing for cloud commitment management. The listing says that everything happens inside the customer's own cloud account. The company making this claim is Archera, whose connector links Claude to commitment portfolios on AWS, Azure and Google Cloud.